# Glossary: attribution terms for plugin activity

These terms appear when a Claude Enterprise organization traces the origin of its plugins through the Plugins API and the Compliance API Activity Feed.

**Activity Feed.** This is the organization's audit record for writes made through the Plugins API. A write that leaves every field and setting as it was adds nothing to it.

**`api_actor`.** The feed uses this actor type for a Plugins API write. It stands for the API key that sent the request and carries that key's `apikey_` ID.

**`created_by`.** This field appears on plugins and plugin versions. When an API key creates one of them through the Plugins API, the field holds the same `api_actor`, with the same `apikey_` ID, that the feed shows for the write. On a plugin, the value is `null` when no creator is recorded.

**`system_actor`.** Versions stored by a Git synchronization are attributed to this actor.

**`claude_plugin_created`.** This event marks a plugin that came into being in one of two ways: an upload, through the API or in claude.ai, or an accepted request to publish. Git synchronization is the exception. A plugin that it creates emits only `claude_plugin_version_created`, and a plugin that it removes emits no per-plugin event.

**`marketplace_created`.** This event concerns the container, not the plugin. It is emitted when the first upload creates the library marketplace.

Taken together, the terms give two routes to the key behind an API upload. One is the feed event, and the other is `created_by` in the response to `GET /v1/organizations/plugins/{plugin_id}`. Both name the same key.